**Can I treat every "memory store created" notification in Claude Managed Agents as proof that our own code made the store? I want to match them against our create calls.**

The two counts may not match. The webhook `memory_store.created` fires when you create a memory store, and it also fires when an Anthropic-operated process clones one of your stores. An event with no corresponding call in your logs can be such a clone, so your matching logic should allow for it.

Archive events do not line up one-to-one with calls either. `memory_store.archived` fires when a store is archived, but re-archiving an already-archived store emits nothing. Code that waits for a webhook after every archive request would wait in vain on the repeat. No `memory_store.updated` type exists.